Before trying a form-filling tool, a retired teacher has three questions: what it costs, whether she must sign up for anything, and what becomes of her answers and the file she sends.

The marketplace listing for Basic Docs, a Claude plugin for filling out government forms, answers all three. On cost and sign-up it says "Free, no account." On her answers, it says they stay in the link, meaning the link Claude gives her to check, sign and download the filled PDF. On files, it says a PDF that a person sends is deleted after 24 hours. These are the listing's own statements about the plugin. If the teacher sends a PDF on Monday morning, by that account it is deleted after the 24 hours have passed.